**Worked example: a hypothetical team follows Anthropic's six modernization steps**

Suppose a company plans to modernize a legacy system with Claude Code, using Anthropic's September 2026 guide to AI-driven code modernization.

**Getting commitment.** The budget is hard to estimate and the project stalls, the inertia that the guide describes even now that timelines are shorter. The guide says the main difficulty is usually consensus among the teams that own and depend on the system, so leadership builds the business case and sets goals alongside step 1.

**Step 1, define the target.** To decide what stack and behavior the new code must have, the team runs the code modernization plugin's `assess`, `map` and `extract-rules` commands. Engineers review the mined business rules, which carry source citations. The guide says Claude can map dependencies and document forgotten workflows but may miss how the system fully behaves, so the team also interviews business users and developers and reads internal documentation.

**Step 2, create the certificate.** The team selects the conditions that together give the strongest cumulative evidence that a change is correct against the target. Each can be checked without a human in the loop, so the workflow can iterate until a change passes or flag it for human review.

**Step 3, set the promotion policy.** This is the path certified changes take to production. Two groups disagree over how much risk a change can carry. The business case anchors the tradeoffs here and in the certificate, with the risk of not modernizing as the counterweight.

**Step 4, put the prerequisites in place.** These are the environment, CI/CD, review capacity and approvals.

**Step 5, build and refine the agentic workflow** that produces the changes.

**Step 6, run the modernization.** The team proves the workflow end to end on a small partition of the codebase, then scales.